**Why two colleagues have different options in the same Claude organization**

When one member of a Claude Team or Enterprise organization can invite people or pay invoices and another member cannot, the difference comes from the permissions attached to each person's account. Those permissions are determined by the member's role. The built-in choices on both plans are Primary Owner, Owner, Admin and User, and whichever role someone holds governs both what is visible to them and which actions they can take.